**Staleness and zombie windows**

Staleness and zombie windows are two lifecycle settings gathered by the `oncall-setup` skill in Anthropic's oncall-kit. The first is how long an open incident stays quiet before Claude posts a "looks stale" nudge, with 24h suggested. The second is how long before it appears on the handoff's zombie list, with 72h suggested. Humans set the final numbers under the kit's rule 15, and the windows gate what Claude says, never what it changes.